Orion's plugin for Claude covers four main uses, drawing on Orion Connect (Orion's portfolio accounting solution) and Redtail (Orion's CRM). The first is preparing for client meetings and the second is capturing follow-ups afterward. The third is prioritizing the opportunity pipeline, and the fourth is turning reports into talking points for a client or team conversation.